**Three Bedrock questions with one place to look**

Which regions accept a given Claude inference profile ID? Is there a region where the base model ID works without any prefix? How do you turn on the 30-day data retention that Claude Opus 5.6 requires when your account lacks confirmation for zero data retention? For Amazon Bedrock, all three questions lead to the same AWS resource. Open the relevant model's card among AWS's Anthropic model cards, which list profile IDs by region and include the retention instructions.